**Claude is enabled workspace-wide. What decides on or off for a channel after it's removed from Claude Tag?**

Inheritance decides. A removed Slack channel inherits whether Claude is on, so removal doesn't guarantee that Claude stays out, and Claude can come back. Removal also permanently deletes the channel's settings, sessions, memory, and other Claude Tag data.

If all you want is Claude off, keep the channel's Terraform resource and set `enabled = false` in its `settings`, along with any other settings you want to keep:

```hcl
resource "anthropic_beta_claude_tag_slack_channel" "incidents" {
  slack = {
    workspace_id = "T01ABCD2EFG"
    channel_id   = "C0123456789"
  }

  settings = {
    enabled = false
  }
}
```

This resource calls the Claude Tag API, a beta for Claude Enterprise organizations only.